**Q: I maintain client code and noticed that the early MCP SDK conformance checks were all about servers. Why were they "simplified", and why were clients left for later?**

They were an interim measure. When the Model Context Protocol (MCP) proposal SEP-1730 on SDK tiers was created on 2025-10-29, a comprehensive proposal for conformance testing was still being developed and was expected to take some time to implement. SEP-1730 introduced simplified conformance tests so that there would be at least some automated way to check whether an SDK has a full set of features.

Server features came first for two reasons: there were many more MCP servers than clients, and the vast majority of developers using SDKs were server implementers. SEP-1730 is now Final and kept as a historical record.